**Q: I got `authorization_check_unavailable` while just registering a bucket. No workspace is involved yet, so I figured approval errors couldn't happen at this step.**

They can. In the Admin API for customer-owned storage (Enterprise Frontier Safeguards, beta), registering and activating a bucket can return both `authorization_check_unavailable` and `grant_required`, the same two codes that the attach request returns. At those earlier steps the message is about your organization's approval, not a workspace's.

`authorization_check_unavailable` arrives as `error.details.error_code` on a 503 with a `Retry-After` header, and it means Anthropic's approval couldn't be checked at that moment. Wait the number of seconds that `Retry-After` gives, then send the same request again. When an attach request gets this error, nothing has changed.